During code review, Daniel flagged a colleague's change to their Model Context Protocol (MCP) server. The change read a key called `traceparent` from `_meta`, and Daniel remembered that keys in `_meta` are conventionally given a DNS-style prefix. He asked for one to be added.

The colleague's code was right. MCP proposal SEP-414 (created 2025-04-25, Final) documents an exception to the DNS prefixing convention for the OpenTelemetry trace context keys `traceparent`, `tracestate` and `baggage`. They appear in `_meta` under their plain names. The stated reason is compatibility: existing implementations and the OpenTelemetry semantic conventions already use the unprefixed keys.

Daniel can approve the change with the key left as `traceparent`. If he wants the authoritative wording, it lives in the current MCP specification, since SEP-414 is preserved as a historical record.